Before running an unfamiliar command in `ant`, Anthropic's command-line tool for the Claude API, a developer may want to check what flags and parameters it takes. That information is available from the CLI for every subcommand. Type the resource and action, then end the line with `--help`. A developer about to upload a file, for instance, can look up the options like this:

```bash
ant files upload --help
```